**Q: If my agent needs to sign up for some outside service, my understanding is that AgentMail can use the agent's own inbox as its identity for that. Correct?**

That's correct. The AgentMail plugin in the Claude marketplace has a component called `agentid` for this job. It creates accounts for an agent at third-party services using AgentID, and an AgentMail inbox, meaning an email inbox belonging to the agent, serves as the agent's identity. The `agentid` component also lets you see where each inbox already has an account, so you can check whether a given inbox is registered with a service before creating an account there.